The `organization` target of Remove Plugin Installation Setting, an endpoint of the Plugins API for Claude Enterprise organizations, deletes an organization-owned Plugin's organization-wide installation setting. Afterward the Plugin uses the default installation setting of its marketplace. Settings that RBAC Groups hold for the same Plugin are untouched and remain in place. If the Plugin already inherits its marketplace's default, it holds no `organization` setting, and the call returns 404.

```
DELETE /v1/organizations/plugins/{plugin_id}/installation_settings/organization
```